A Compliance Access Key, created in claude.ai, is the credential that tests the chat, file, project, and session endpoints in a full Compliance API sandbox. Its counterpart, an Admin API key from Claude Console, tests the Activity Feed, the log of organization events. Both kinds of key become usable in one environment when the sandbox joins a Claude Enterprise sandbox organization to a Claude Console organization beneath the same parent organization.